Three items sit on the backlog of a language school's Go enrolment assistant: attach a remote tool server, let executed code call the course lookup tool, and add sample arguments to that tool. The tech lead wants to know which of them depend on a beta.

Only the first does. In the Anthropic Go SDK for the Claude API, attaching an MCP server is the MCP connector, which is beta. It goes through `client.Beta.Messages.New` with `Betas: []anthropic.AnthropicBeta{anthropic.AnthropicBetaMCPClient2025_11_20}`.

The second item is programmatic tool calling, set with `AllowedCallers`. The third is input examples, set with `InputExamples`. Both are plain fields on `anthropic.ToolParam` and need no beta namespace and no header.

```go
AllowedCallers: []string{"code_execution_20260120"},
InputExamples:  []map[string]any{{"course_id": "FR-101"}},
```

A tool that sets `AllowedCallers` needs `CodeExecutionTool20260120Param` declared beside it in `Tools`.